**Q: What happens between my question and the final answer in the enterprise-search plugin?**

The plugin's search-strategy skill (anthropics/knowledge-work-plugins) lays out four stages for Claude. First, the user query is decomposed into separate queries, one set per source. The skill's flow shows queries for `~~chat`, `~~email`, `~~cloud storage`, Wiki and `~~project tracker`, where the names starting with `~~` are placeholders for the connected tools. Second, those queries are executed in parallel rather than one after another. Third, the results are merged, ranked and deduplicated, a step the skill labels "Merge + Rank + Deduplicate". Last, Claude produces a synthesized answer from the combined results.